When a teammate reports that they can see an MCP tunnel in the Claude Console but cannot modify it, look at which role they hold in the Claude Platform organization. Viewing without editing is the expected behavior for organization developers. The change has to be made by someone with more authority over tunnels in the Console, and the role that grants it is the admin organization role.